**AI training for life scientists who are new to AI**

Working at the bench, in computational research or in a clinical role within the life sciences puts a person in the intended audience of one Claude Academy course, even if that person has never used AI before. No AI experience is needed to take it. The course that fits this description is AI Fluency for Scientists (beta).